Asking a user for consent and exchanging credentials for a token happen at different addresses in Zoom OAuth. Consent belongs at `https://zoom.us/oauth/authorize`, while token exchange goes to `https://zoom.us/oauth/token`. A Chatbot API token request shows the second address in use, where `credentials` is the base64-encoded client ID and secret:

```javascript
const response = await fetch('https://zoom.us/oauth/token', {
  method: 'POST',
  headers: { 'Authorization': `Basic ${credentials}` },
  body: 'grant_type=client_credentials'
});
```

This division of the two URLs is the advice of the Zoom plugin's team-chat API Selection Guide in the anthropics/knowledge-work-plugins repository.